With an agent ID in hand and an empty Linux server, a developer of a ferry-timetable app needs a checklist for getting the agent's commands to run on that server.

Claude Managed Agents self-hosted sandboxes (beta, header `managed-agents-2026-04-01`) cover this. On the Claude API with the `ant` worker, the process that serves the environment's queue, the order is:

1. Create a self-hosted environment in the Claude Console or through the API.
2. Generate its environment key in the Console.
3. On the server, export `ANTHROPIC_ENVIRONMENT_KEY` and `ANTHROPIC_ENVIRONMENT_ID`, then install the `ant` CLI.
4. Create `/workspace` and run `ant beta:worker poll --workdir /workspace`.
5. From your own machine, using the Claude API key, read the queue stats and confirm that `workers_polling` is at least 1.

The Claude API key stays off the server, where tool calls could read it.